A team on Claude Opus 5 or Claude Opus 5.5 relies on fast mode and finds that Claude Opus 5.6 doesn't have it for their requests. Two paths remain. They can use Claude Opus 5.5:

```json
{"model": "claude-opus-5-5", "max_tokens": 4096, "speed": "fast", "messages": [{"role": "user", "content": "..."}]}
```

Or they can adopt Claude Opus 5.6 and accept standard speed:

```json
{"model": "claude-opus-5-6", "max_tokens": 4096, "messages": [{"role": "user", "content": "..."}]}
```

Apart from the model ID, the only difference between the two Messages API bodies is the `speed` field.